An engineer at a logistics company watches an agent save carrier notes to a file in a container on the company's hardware. He opens the Console at once and finds the old text. His first idea is a cron job that pushes the files up.

The notes live in a Claude Managed Agents memory store, and in a self-hosted environment the SDK worker already synchronizes it. `EnvironmentWorker` (Python, TypeScript or Go) keeps a working copy on disk and reconciles it after tool calls, no more than once per sync interval. The default interval is 15 seconds. Each reconciliation goes in both directions: remote changes get written to disk, and files the agent modified get uploaded.

A short lag is therefore expected. The interval can be lowered to a minimum of 5 seconds with `memory_sync_interval` (Python), `memorySyncIntervalMs` (TypeScript) or `MemorySyncInterval` (Go), at the cost of more memory-store requests.